**Q: I denied calendar permission to Claude on my Android phone. Does that mean it can't help me add events at all?**

It can still help. The permission covers reading: Claude for Android needs your approval to read your calendar and view events. Writing is treated differently, because Claude can write to your calendar or draft calendar events using just Android's system UI, with no permissions required.

A request like "Schedule a team lunch for next Thursday at noon" can therefore be drafted without the permission, while "What meetings do I have tomorrow?" depends on read access, as does finding free slots. Whether an event can be edited depends on your ownership of it. Review the event in your calendar app before saving.